Grant writers at a theater nonprofit click "draft proposal," and a Ruby job makes one non-streaming call to Claude. The developer has configured nothing about waiting and wonders whether a stuck call could hang the job forever, and what to rescue if it doesn't.

The Anthropic Ruby SDK sets a limit by default: a non-streaming request times out after 10 minutes. The error raised on timeout is `Anthropic::Errors::APITimeoutError`. Requests that time out are retried by default, up to two times (three attempts in all), so the job can wait longer than 10 minutes before it sees the error.

```ruby
anthropic = Anthropic::Client.new

begin
  anthropic.messages.create(
    max_tokens: 1024,
    messages: [{role: "user", content: "Draft a proposal summary."}],
    model: :"claude-opus-5-6"
  )
rescue Anthropic::Errors::APITimeoutError => e
  warn(e.cause)
end
```

`cause` holds the underlying exception. The `timeout` and `max_retries` options change the limit and the retry count.